**Glossary of CSS names in the Claude button**

The Claude button is the control that an application shows for signing in with Claude or for Linked billing. Both belong to Claude Platform OAuth, a prerelease Beta Service that can change during the beta and might not be suitable for production use.

**`claude-button`.** The base class. It defines the light button and sets four custom properties (CSS variables). It also sets the words at weight 500 in the system's sans-serif font, 14 pixels by default.

**`claude-button-dark`.** A second class, written beside the first as `class="claude-button claude-button-dark"`. It gives the dark button by assigning new values to the same four variables.

**`--claude-button-fill`.** The background: `#FFFFFF` on the light button and `#141413` on the dark one.

**`--claude-button-fill-hover`.** The background while the pointer is over the button: `#F5F4ED` for light, `#262624` for dark.

**`--claude-button-text`.** The color of the words: `#141413` for light, `#FAF9F5` for dark. One rule applies it, with no text decoration, to every link state:

```css
.claude-button,
.claude-button:link,
.claude-button:visited,
.claude-button:hover,
.claude-button:focus,
.claude-button:active {
  color: var(--claude-button-text);
  text-decoration: none;
}
.claude-button:hover {
  background: var(--claude-button-fill-hover);
}
```

Hovering therefore changes the background and leaves the color of the words alone.

**`--claude-button-border`.** The color of the border: `#87867F` on the light button and `#73726C` on the dark button.

**`#141413`.** The value that appears under two different names above. A search for it finds the light button's text and the dark button's fill.